The `/login` command in Claude Code gained a new ability in version 2.1.335 (December 3, 2026): a way to finish signing in to an organization's gateway through the gateway's identity provider. The addition applied to two situations, namely working over SSH and running on Linux with no display.

```
/login
```